Clearing a widget from the iOS Home Screen is different from deleting it. For a widget that Claude made (a beta feature on Pro, Max, and Ultra), the widget still exists after it is cleared, and any scheduled task behind it continues to run. To clear it this way, touch and hold the widget, then choose "Remove Widget" and confirm with "Remove."